**How an MCP server knows when not to ask the Claude user for input**

Before sending Claude an elicitation request, a form or link that asks the person for input, a remote Model Context Protocol (MCP) server checks whether the current call allows one. Without a declared `elicitation` capability, the right response is an ordinary result naming the missing input. With one declared, the request still might never reach a person. The answer can change between calls, so the check belongs in every `tools/call`. On specification version 2026-07-28, Claude puts the declaration here:

```
params._meta["io.modelcontextprotocol/clientCapabilities"]
```